# Worked example: a Windows developer prepares for Claude Managed Agents

Dana develops on a Windows laptop and wants to try Claude Managed Agents (beta) through the Claude API. She already has a Claude Console account.

**Installing.** Anthropic's `ant` CLI has a Homebrew command, `brew install anthropics/tap/ant`, but that option is for macOS. The curl installer covers macOS, Linux, and Windows Subsystem for Linux (WSL), so Dana opens a WSL terminal and runs:

```bash
curl -fsSL https://platform.claude.com/install/ant.sh | sh
```

**Signing in.** In the same terminal she runs:

```bash
ant auth login
```

Her browser opens. Dana belongs to two organizations and this is her first sign-in, so she selects one of them and then chooses a workspace.

**Choosing where to run code.** Because she authenticated with the CLI inside WSL, she runs her scripts from WSL as well. That is what lets the code find her sign-in.

**Setting up the agent.** An agent in Managed Agents bundles a model, system prompt, tools, MCP servers, and skills. Dana lets Claude Code set it up for her with one command:

```text
/claude-api managed-agents-onboard
```

**Knowing what to expect.** Once a session, meaning a running instance of the agent, is underway, her application and the agent exchange messages called events. These include user turns, tool results, and status updates. Her test sessions are stateful resources whose transcripts stay until she deletes them. Managed Agents is not eligible for zero data retention (ZDR), apart from self-hosted Managed Agents under Legacy ZDR.